**SPIRE is running. Does each service that calls the Claude API need its own setup there?**

Every workload that authenticates to the Claude API with SPIRE under Workload Identity Federation (WIF) needs a SPIRE registration entry. An entry maps the workload's runtime selectors, such as a Kubernetes namespace and service account, to a SPIFFE ID, which is an identity URI shaped like `spiffe://<trust-domain>/<path>`.

If the workload already has an entry, write down its SPIFFE ID; otherwise register it first. You need that ID on the Anthropic side, where it goes in the `subject_prefix` of the federation rule that matches the workload. A workload registered as `spiffe://prod.example.com/ns/inference/sa/worker` would use that string as its `subject_prefix`.